An engineering manager's team signs in to Claude Code with claude.ai and works through a company gateway. People ask how much of their plan they have used, and when a `429` appears nobody can say whether to wait briefly or whether a cap was hit. The gateway turns out to discard rate-limit headers.

The `anthropic-ratelimit-unified-*` response headers carry this information, and a gateway should forward the upstream's values unchanged on every response. Claude Code uses them in two situations. On successful responses, it reads them to display usage against plan limits for developers signed in with claude.ai. On a `429`, it reads them to distinguish a plan limit or spend cap from a temporary throttle.

The gateway operator should let these headers through on successes as well as errors, since forwarding them only on failures leaves the usage display without its data.